An open-PO balance that would pass $100k for a single supplier is one of just two events that send a StockPilot notification to Finance, where PO stands for purchase order. Suspected duplicate POs are the other. Routine messages are never addressed to Finance. This limit is set by the routing table in the notify-templates skill, from the StockPilot workshop of Code with Claude 2026.